The floor layout in Anthropic's claude-for-manufacturing plugin is a record of what was read from a plant's floor plan. It is kept inside the plant profile, with one section for each site, and it travels with the profile on the plant setup page, which every skill brings in with `plant_setup.py find`. The plugin's floor layout contract specifies that the drawing itself is never stored, only the information read from it.